**Briefing: the Brandfetch plugin in the Claude marketplace**

Brandfetch is a plugin listed in the Claude marketplace at claude.com/marketplace/plugins/brandfetch. Its tagline is "Make everything Claude creates on-brand", and its stated purpose is to make Claude's output both look and sound on-brand. The listing page carries an "Add to Claude" link.

**What "on-brand" means here.** The listing ties the term to how a company actually looks and talks. It describes a brand's full identity as four things: logos, colors, fonts, and voice. The first three concern appearance, and the fourth concerns the way a company expresses itself in words. This division matches the two verbs in the plugin's purpose, "look" and "sound".

**How the listing says it works.** According to the listing, Brandfetch pulls that identity into the user's conversation with Claude. With the logos, colors, fonts, and voice present in the conversation, Claude can generate material grounded in them. Three kinds of output are named: decks, emails, and assets.

**What stands behind it.** The listing says the plugin is backed by Brandfetch's index of brands and gives the size of that index as 50M+ brands, meaning more than 50 million. The index belongs to Brandfetch, and the figure is the listing's own claim.